Turning away oversized uploads before they reach Claude takes three steps: pick an input limit, measure the request, and compare. Over the limit, the app asks the user for a shorter file, and otherwise it sends the request. In Python, with `messages` holding a request to summarize a PDF:

```python
MAX_INPUT_TOKENS = 200_000

count = client.messages.count_tokens(model="claude-opus-5-5", messages=messages)

if count.input_tokens > MAX_INPUT_TOKENS:
    print("This file is too long. Try a shorter one.")
else:
    response = client.messages.create(
        model="claude-opus-5-5", max_tokens=4096, messages=messages
    )
```

The measuring step is the Claude API's token counting call, `count_tokens()`, and its `input_tokens` value drives the comparison. The model here is Claude Opus 5.5.